**I'm short on time. If I pick quick start in the regulatory-legal plugin, it still walks me through every question, just faster, right?**

No, quick start skips most of the interview. The cold-start-interview skill in the regulatory-legal plugin, part of `anthropics/claude-for-legal`, branches on the choice you made earlier between quick and full setup. On the quick path Claude asks only Part 0, which covers your role, practice setting and integrations, plus the scope of your watchlist of regulators. It then writes the configuration with `[DEFAULT]` markers on everything else, including default values for the materiality threshold, the digest cadence and the policy library structure. The full setup path is the one that runs the entire interview flow.